The tooltip `label` callback in the doughnut chart pattern of the build-dashboard skill (data plugin, Anthropic's anthropics/knowledge-work-plugins repository) reports each segment's share of the whole. It adds up every value in the dataset, divides the segment's `context.parsed` value by that total, and rounds the percentage to one decimal place. The returned text holds the label, the value passed through the skill's `formatValue` formatting helper in `'number'` format, and the percentage in parentheses.

```javascript
label: function(context) {
    const total = context.dataset.data.reduce((a, b) => a + b, 0);
    const pct = ((context.parsed / total) * 100).toFixed(1);
    return `${context.label}: ${formatValue(context.parsed, 'number')} (${pct}%)`;
}
```